**Troubleshooting: a manual Go tool loop meets `pause_turn`**

*Applies to:* hand-written tool loops on the Claude Messages API using the Anthropic Go SDK, when the request includes server-side tools, meaning tools such as web search or code execution that run on the server rather than in your code.

*Symptom:* the loop ends before the work is done, and `resp.StopReason` equals `anthropic.StopReasonPauseTurn`.

*Cause:* a server-side tool reached its iteration limit, and the loop treated the pause as a final stop.

*Fix:* resume the turn. Keep the paused assistant response in the history, add no user message, and issue the request again. With `continue`, the next pass through the loop does the re-sending.

```go
pauses := 0
for {
    resp, err := client.Messages.New(context.Background(), anthropic.MessageNewParams{
        Model:     "claude-opus-5-6",
        MaxTokens: 16000,
        Messages:  messages,
        Tools:     tools,
    })
    if err != nil {
        log.Fatal(err)
    }
    messages = append(messages, resp.ToParam())

    if resp.StopReason == anthropic.StopReasonPauseTurn {
        pauses++
        if pauses > 5 {
            log.Fatal("turn still paused after 5 resumes")
        }
        continue
    }
    pauses = 0

    if resp.StopReason != anthropic.StopReasonToolUse {
        break
    }
    // run client-side tool calls and append their results
}
```

*Symptom:* the loop resumes without end.

*Fix:* cap consecutive resumes. The counter above allows five and then fails. Any other stop reason zeroes it, so only an unbroken run of pauses counts toward the cap.

*Also check the container.* After any response comes back with a container, every later request must include that container's ID. A request that resumes a paused turn is a later request like any other, so it needs the ID as well. The snippet above omits container handling.